`/config` changes a Claude Code setting in `-p` mode, the non-interactive mode that you start with `claude -p`. It takes the setting as a `key=value` argument, with the setting's name before the equals sign and the new value after it. For example, `/config verbose=true` sets `verbose` to `true`:

```bash
claude -p "/config verbose=true"
```